**Registry paths for the MCP tunnel artifacts? I'm setting up a copy into our private registry.**

All three artifacts of the Claude Enterprise MCP tunnel live under `us-docker.pkg.dev/anthropic-public-registry`, with the Helm chart under `charts/` and the two container images under `images/`:

```
us-docker.pkg.dev/anthropic-public-registry/charts/tunnel@<chart-digest>
us-docker.pkg.dev/anthropic-public-registry/images/tunnel-gateway@<gateway-digest>
us-docker.pkg.dev/anthropic-public-registry/images/tunnel-client@<client-digest>
```

Each reference ends in `@` and a digest that starts with `sha256:`. Fill those in from the MCP tunnel releases page, not from the registry, since older signed releases also pass the signature check. Verify all three with cosign 3 or later, and copy the release to your private registry once they pass.